**Reusing baseline repeats in a Claude migration**

Repeated baseline runs, made to measure how noisy an eval is, have a second use when the goal is lowering a Claude app's cost. Their transcripts reveal what fraction of tokens is output and how many turns a task consumes, so neither number requires fresh spending. Only a third measurement needs new runs: the old model is evaluated once or twice more, cheaply, at another effort setting to see how much effort matters. Together these three readings make up the round-0 diagnostic.